Two questions describe any `tool_result` block that an application sends for a slow custom tool on the Messages API. When was it sent? Directly after the call makes it the first result, and any time afterward makes it a late result. Does it end the call? If it carries `status: "running"` it doesn't, and it is a running result. Otherwise it does, and it is a final result. These four terms are the vocabulary of async tools, which Claude Opus 4.8 and newer models support.